**Documenting required variables and coding conventions in CLAUDE.md**

When a project needs certain environment variables, its CLAUDE.md file can name each one, say what it is for, and then give the setup steps:

```markdown
Required:
- `<VAR_NAME>` - <purpose>

Setup:
- <setup step>
```

The project's own coding conventions, including cases where one approach is preferred over another, go in a separate bulleted list:

```markdown
- <convention>
- <preference over alternative>
```

The claude-md-improver skill in Anthropic's claude-md-management plugin titles the first of these sections Environment and the second Code Style in its `templates.md` reference.